The effort parameter, which steers adaptive thinking, has a default on the Claude API that varies by model:

| Model | Default effort |
| :---- | :---- |
| Claude Fable 5.2 | `high` |
| Claude Opus 5.6 | `medium` |
| Claude Sonnet 5.6 | `medium` |
| Claude Haiku 5.5 | `medium` |

Claude Haiku 4.5 has no default value because it does not support the parameter at all.